The two-person team behind an online plant shop gave their agent custom tools for looking up orders, issuing refunds and wiping a customer's cart. Refunds should always wait for a human, and the wipe tool should never run for now. They had been writing name checks inside each tool.

Their tools live in an sdk-type MCP server in the TypeScript Claude Agent SDK, and version 0.3.301 added per-tool permission policies to that kind of server config. An entry in the config's `tools` carries a `permission_policy` with one of two values:

```ts
permission_policy: 'always_ask'   // the refund tool
permission_policy: 'always_deny'  // the wipe tool
```

The policies were applied on `initialize` and on `setMcpServers()`, so they take effect both at session start and when the host sets its servers through that call.